A junior developer loses part of an afternoon to a tool that behaved in a way she never expected. Nothing went down and nobody was paged, so a full write-up seems excessive, yet she doesn't want a teammate to hit the same trap.

The On-Call Kit, Anthropic's reference implementation for putting Claude in an incident channel, keeps a format for this in its `lessons.md` log. A GOTCHA entry records a tool or environment surprise that is not an incident, and it takes exactly one line:

```
- GOTCHA ({{date}}): {{the surprise, and the rule it implies — one line}}
```

The line has two parts after the date: the surprise itself, and the rule that follows from it. It has no heading or table and none of the fields that incident and investigation entries carry.